The switch step in replacing a Claude Admin API key sits between creating the new key and deleting the old one. An Admin API key is the credential for APIs that manage and report on an organization. In this step you point your program at the new key and check that its calls succeed. The program sends the key in a header:

```
Authorization: Bearer <credential>
```

The `x-api-key` header also works for a key. Delete the old key only after this check, whether it is a Console or an Enterprise Admin API key.